**Failing loudly in PHP when a Claude response has no text block**

Decoding a structured output depends on first finding the text that holds the JSON. Structured outputs make Claude's response follow a JSON schema, and in the Claude PHP SDK a raw-schema reply is read from `$message->content`. If no text block is present, stopping with a clear error exposes the problem at the point where it occurs.

```php
$textBlock = array_find($message->content, static fn ($block): bool => $block instanceof \Anthropic\Messages\TextBlock)
    ?? throw new \RuntimeException('No text block found.');
$data = json_decode($textBlock->text, associative: true);
```

The search is done by `array_find()`, the guard is `?? throw new \RuntimeException(...)`, and the decoding is `json_decode()` with `associative: true`.